Zoom RTMS does not reconnect by itself, so retry logic is the application's job. The Zoom Plugin's RTMS connection reference gives two time limits: the media server tolerates 65 seconds of keep-alive lapse before timing out, and the signaling server allows 60 seconds to reconnect. Its example applies exponential backoff on the WebSocket `close` event, doubling the delay up to 30,000 ms.

```javascript
ws.on('close', () => {
  // Implement exponential backoff
  setTimeout(() => reconnect(), retryDelay);
  retryDelay = Math.min(retryDelay * 2, 30000);
});
```